**Comparing the tools in Vertiso Memory**

Vertiso Memory, a memory plugin for AI agents in the Claude marketplace on claude.com, offers what its listing calls a small, composable toolset. The tools are exposed over MCP, the protocol that lets a client application call them.

Four tools handle storing and retrieving, and the listing gives each a distinct job:

| Tool | Purpose |
|---|---|
| `remember` | Captures a durable fact |
| `recall` | Hybrid search with synthesized answers |
| `search` | Ranked hybrid record lookup |
| `get_memory` | Inspects specific memories |

The closest pair is `recall` and `search`. Both are described as hybrid, and they differ in their output: `recall` produces a synthesized answer, while `search` looks up records and ranks them. When particular memories need to be examined, the tool is `get_memory`.

Session tools serve a different purpose, which is continuity. The listing's examples are hello, handoff and wrap-up, and it says that such tools let work carry on cleanly from one session or device to another.

In all, the listing names 14 tools. Besides the four in the table, they are `archive_memory`, `forget`, `goodbye`, `handoff`, `handoff_resume`, `hello`, `list_recent`, `unarchive_memory`, `update_memory` and `whoami`.

Retrieval and synthesis involve outside parties. According to the listing, memories are sent to third-party large language model (LLM) providers solely for those two purposes, under the providers' standard no-training API terms. The listing also states that users' data belongs to them, that the maker of Vertiso Memory does not train AI models on user content, and that memories can be deleted upon request.